Campaign mode in the Zoom Contact Center Android SDK is a flow in which the channel is chosen from campaign data. The lifecycle guide in the partner-built Zoom plugin describes it this way: the app requests campaigns with the campaign API key, selects a channel from the campaign metadata, and reinitializes the service using a campaign-mode item. The guide adds that conflicting channel services should be released or ended before the switch.